**One added line for schema-following calls**

Suppose the handler for your `get_weather` tool reads a required `location` string from each call, and you want Claude's input to follow the `input_schema` that declares it. In the Claude API, you get this by adding one field to the custom tool's definition, shown here as JSON:

```json
"strict": true
```

The feature that this field enables is called strict tool use.